**Q: I assumed the NetDocuments plugin for Claude only finds files and can't help with writing anything new. Is that right?**

No, its Claude marketplace listing describes more than finding files. The NetDocuments plugin connects Claude to your NetDocuments repository, and the listing names three things you can do beyond search and retrieval: ask questions, generate playbooks, and draft new documents based on your precedents. Drafting new material from your precedents is therefore one of the stated uses. The listing attaches a condition to all of this, saying that it happens "with full respect for your organization's permissions and governance policies." That statement about permissions and governance is the listing's own description of how the plugin behaves.